**My guess is the Zoom Accounts API operation for listing roles is called something like `listRoles`. Close?**

Not quite: the operation ID is simply `roles`. It belongs to `GET /roles`, which lists roles. Its counterpart on the same path is `POST /roles`, which creates a role and has the operation ID `createRole`.

```
GET  https://api.zoom.us/v2/roles
POST https://api.zoom.us/v2/roles
```

These are two of the eight operations in the Roles tag, according to the Accounts reference of the Zoom plugin's rest-api skill in Anthropic's knowledge-work-plugins repository. That file states that its methods and paths are generated from the official Zoom API Hub `paths` object.